**Allowing plugin MCP servers and setting a Windows helper script in Claude Desktop**

A list of the plugin MCP (Model Context Protocol) servers that an organization allows became configurable in Claude Desktop on 2026-09-17, with v2.2553.0. Each entry is an object holding a server URL, and the list lives at `mcp.allowedPluginServers` in JSON:

```json
{
  "mcp": {
    "allowedPluginServers": [
      { "serverUrl": "<string>" }
    ]
  }
}
```

Device management (MDM) deployments call this key `allowedPluginMcpServers`. A Windows-specific helper script for inference credentials arrived in that version too. It is a string at `inference.credential.commandWindows`, with the MDM key `inferenceCredentialHelperWindows`.